# Side by side: CLI sign-in and API key on a developer's machine

A Claude Console account holder can authenticate to the Claude API by signing in with the `ant` CLI or by setting an API key. For local development, the CLI sign-in is the recommended one.

| Question | CLI sign-in | API key |
|---|---|---|
| What do I type? | `ant auth login` | `export ANTHROPIC_API_KEY="sk-ant-..."` |
| What happens next? | The browser opens for sign-in. | The variable is set for the current shell session only. |
| What comes first? | Install the CLI. | Create an API key. |
| Who uses the credential? | The SDK and the CLI use it automatically, unless `ANTHROPIC_API_KEY` is set. | The SDK and the CLI read the variable automatically. |
| Is `ant` needed? | Yes, it performs the sign-in. | Yes, if you want to run the CLI examples in the Agent Skills quickstart. |

**The first sign-in has extra prompts.** On your first `ant auth login`, you select a workspace. If you belong to more than one organization, you select the organization before the workspace.

**The two methods interact.** Automatic use of the signed-in credentials stops applying when `ANTHROPIC_API_KEY` is present in the environment. A developer who exported a key earlier in the session and then signs in should not assume that the SDK or the CLI is using the sign-in.

**A third option covers automated environments.** When code runs in CI, or on a server that has an identity provider, set up Workload Identity Federation instead of the CLI sign-in.